**Q: I implemented an early draft of MCP 2026-07-28 and return `-32004` for an unsupported protocol version. Did the numbers move before release?**

They did. The 2026-07-28 Model Context Protocol (MCP) revision renumbered the error codes introduced in its earlier drafts, placing them in the `-32020` to `-32099` range reserved for the specification:

| Error | Draft code | Final code |
|---|---|---|
| `HeaderMismatch` | `-32001` | `-32020` |
| `MissingRequiredClientCapability` | `-32003` | `-32021` |
| `UnsupportedProtocolVersion` | `-32004` | `-32022` |

Your `-32004` should become `-32022`. The revision also added `HeaderMismatchError` to the schema; before that, it existed only in the transport prose.